A vice president of customer success and one of her customer success managers both request a Monday update from Claude through the Common Room plugin. The VP doesn't want a list of emails to send, while her report needs to know which customers need attention.

The plugin's `Me` context guide separates these roles by the Persona found in `Me`, the Common Room object describing the signed-in user. For a CSM (Customer Success Manager), outputs should focus on health, retention, expansion and champion engagement. For a Manager, Director or VP, outputs should focus on team-level trends, not individual outreach. Under this partner-built plugin from Anthropic's knowledge-work-plugins repository, the CSM's update would be framed around customer health and retention, and the VP's around patterns across her team.